The `chars // 4` estimate in the Claude Cookbook's context engineering notebook approximates the tokens in each content bucket (a group of message content such as file-read results) by dividing its character count by 4. Because this is rough, the Python code then multiplies each estimate by `api_total / total_est`, so the total matches the context size reported by API usage. Here `buckets` holds character lengths and `api_total` is the reported size:

```python
breakdown = {k: (len(v), sum(v) // 4) for k, v in buckets.items() if v}
total_est = sum(tok for _, tok in breakdown.values())
scale = api_total / total_est if total_est else 1.0
```